**Q: I've written plenty of prompts for Claude, and when I add examples I normally pick the most typical inputs. Is that the best use of them?**

Give priority to the difficult inputs. Multi-shot prompting, which means including several sample input/output pairs in the prompt, is especially useful for edge cases. The best practice is to focus your examples on the corner cases that Claude might struggle with or misclassify.

In tweet sentiment classification, sarcasm is such a corner case. "Oh yeah, I really needed a flight delay tonight! Excellent!" uses positive words but should be labeled "Negative". Including that pair gives Claude a clear pattern for recognizing sarcastic content. A plain example like "Great game tonight!" labeled "Positive" can still sit beside it, with the tricky case added to cover the likely errors.